Parsing the user's arguments, carrying out the requested action with the allowed tools, and reporting the results to the user are the three steps that one sample Claude Code slash command asks of Claude, in that order. The allowed tools in this case are Read, Glob, Grep and Bash, which the command pre-approves in its frontmatter. These steps appear under the "Instructions" heading of `example-command.md`, the legacy-format command of example-plugin in the anthropics/claude-plugins-official repository.